With five minutes left before a client meeting, a banker needs to see what a company has bought and sold lately and how much each deal cost. Prices buried in sentences would slow him down.

The Investment Banking / M&A tear sheet produced by S&P Global's tear-sheet skill (partner-built plugin, GitHub repository anthropics/financial-services) lists the company's own transactions in a five-column table: Date, Target / Divested, Deal Value ($M), Type and Rationale. Type is either Acquisition or Divestiture. The skill's reference requires Deal Value to be a dedicated column and forbids merging values into a Notes or Rationale column, because bankers scan for numbers and a separate column lets them do so.

When no deals are found, the tear sheet carries this sentence instead: "No disclosed transactions in the last 5 years."